**Rollout checklist for Claude Code 2.1.319: gateway, added directories and VS Code**

A team that runs the Claude apps gateway and uses Claude Code in VS Code can work through these checks after moving to version 2.1.319.

**Read the gateway's startup output**

- [ ] Look for a warning that upstreams mix AWS GovCloud with other upstreams.
- [ ] Look for a warning about base URL variables in the gateway's environment.
- [ ] Look for a log warning about an Amazon Bedrock guardrail. It appears when managed settings name the guardrail in a header, which the gateway doesn't forward, and no `bedrock` upstream sets a `guardrail`.

**Review directories passed with `--add-dir`**

- [ ] Confirm that each added directory's own trust dialog has been accepted. Until then the directory does not contribute `extraKnownMarketplaces`.
- [ ] Expect the same for `enabledPlugins` in interactive sessions, where the setting is also withheld until that dialog is accepted.

**Tell VS Code users about two changes**

- [ ] Some links in Claude's replies no longer open in the browser. Those that point at Claude sign-in, connector or API addresses appear as text with the address.
- [ ] The chat panel's diagnostics tool was improved for large workspaces. Files with no problems are omitted, the result is compact JSON, and a minimum severity can be passed as an option.